`best_effort` is a redemption mode for fallback credit, the Claude Messages API beta that discounts retrying a refused request on another model. In this mode a failed token leads to an answer at the normal price, where the default would be a 400 error. Select it by sending an object as the value of `fallback_credit_token`, replacing the plain string. In Python, with `token` holding the value from the refusal's `stop_details`, the object is:

```python
{"token": token, "mode": "best_effort"}
```